Tomasz is writing an internal dashboard for a logistics firm. He copied an identifier from an earlier response into his request URL and now wonders whether he picked the right one, because the response held values beginning with `mem_`, `memver_` and `memstore_`.

List Memories, a beta endpoint of the Claude API on Amazon Bedrock, needs exactly one path parameter: `memory_store_id`. It is a string naming the memory store to list from, and it has the form `memstore_...`. That is the value Tomasz should use, not the ID of an individual memory or a memory version.

```
GET /anthropic/v1/memory_stores/memstore_01Wf3kQ8tZxB2mVr7HcJ4aNd/memories
```

Everything else he might add, such as `path_prefix`, `limit` or `view`, goes in the query string and is optional.